Ms. Okafor records her third-grade lessons with TeachFX and means to go through them. The recordings pile up, because reviewing a whole lesson after teaching all day is more than she can manage. She would settle for knowing what to keep doing and what to change.

A scheduled coaching routine in Claude for Teachers gives her those two answers. The routine is a recurring job that runs at a time the teacher sets, for example every school day at four. When it runs, Claude reads the day's lesson from the teacher's TeachFX recording, then tells the teacher what worked and what to adjust. The recording Ms. Okafor already makes serves as the material for the coaching. Verified US K-12 educators get Claude for Teachers free.